A developer at a bike-rental company is writing the go-live checklist for a station-rebalancing agent. The ticket says only "use the real database," and she wants to know what else must be ready that day.

On a self-hosted Claude Managed Agents server, `store.backend: postgres` turns three settings into requirements, and none of them has a default:

1. `store.database_url`, the PostgreSQL connection string.
2. `server.api_key`, the server API key. It can be skipped only when `auth.refuse_server_api_key` is `true`.
3. `store.credentials_encryption_key`, 32 random bytes in base64 that encrypt stored credentials. It is supplied only through the environment, as `CMA_STORE__CREDENTIALS_ENCRYPTION_KEY`.

The server starts without the third item only if `store.allow_unencrypted_credentials` is `true`, and credentials are then stored in plain text. Certain deployments, Docker Compose among them, need the key despite that setting.